**What pressing `Esc` at a Claude Code prompt records**

The `Esc` key produces different telemetry depending on the permission prompt. At a Bash, PowerShell or file prompt in the interactive CLI, Claude Code logs it the same way as choosing "No". At a WebFetch or MCP tool prompt, it counts as a dismissal with no answer, and so does a turn interrupted during a pending `canUseTool` or `--permission-prompt-tool` request in an Agent SDK or `-p` session. Either way the call is rejected. The `source` attribute of `claude_code.tool_decision` reads `"user_reject"` for the first group and `"user_abort"` for the second.